After "Building with Claude Code", the final lesson of Claude Platform 101 on Claude Academy, one step of roughly 3 minutes comes before the completion badge. That step is the Claude Platform 101 quiz. The course has no other quiz, so the order at the end is the last lesson, then the quiz, then the badge.